The claude.com webinar "How to control costs and show ROI for Claude Code on Google Cloud" covers more than the spend and return named in its title. It also teaches how to measure AI adoption across an organization. The measures it includes are active developers, session counts, and how teams are using skills and plugins.